Taking part in a patent review from a Claude conversation can mean several things: seeing a list of reviews, reading the document and the comment threads on it, responding, and adding or answering comments that are anchored to specific passages. Each of these actions is offered by Lightbringer, a patent and invention management plugin in the Claude marketplace, when it is connected.